**Do I have to use `tool_runner` to give Claude a tool in Python, or can I write the loop myself?**

You can write it yourself. The Claude Cookbook zoom tool notebook (published November 22, 2025) treats the Python SDK's `tool_runner`, a helper that runs the call-and-respond loop for you, as a convenience. Everything it does can be written with plain `client.messages.create` calls.

A hand-written loop puts these edge cases under your control:

- executing tool calls whenever they appear, even on a turn that hit the token cap
- resuming long turns that the server paused
- giving the model one plain turn to answer when a token-capped turn produced neither a tool call nor text
- dispatching tool names explicitly, with an error result for unknown names

The notebook's manual loop runs until the model stops, so add your own cap for production use.